**`CLAUDE_CODE_EXPERIMENTAL_CODE_MODE`**

`CLAUDE_CODE_EXPERIMENTAL_CODE_MODE` is the environment variable that turns on Code Mode in Claude Code when its value is `1`. Code Mode is experimental and off by default; with it on, Claude writes JavaScript that makes several tool calls in one step. It requires Claude Code v2.1.323 or later in an interactive terminal session. Setting the variable in your shell is the way to try the feature.

On macOS, Linux, or WSL:

```bash
CLAUDE_CODE_EXPERIMENTAL_CODE_MODE=1 claude
```

In Windows PowerShell:

```powershell
$env:CLAUDE_CODE_EXPERIMENTAL_CODE_MODE = "1"
claude
```